**`eligible` vs `enabled` in `anthropic-zdr-platform`: which do I check, and when?**

Check `eligible` before opting in and `enabled` after. Both are statuses of an AWS account in the program that provides zero data retention (ZDR) for end customers on Amazon Bedrock. First confirm that the status is `eligible`:

```bash
aws bedrock get-trusted-access-program \
  --program-identifier anthropic-zdr-platform \
  --region us-east-1
```

Then opt in. The account is opted in when the status is `enabled`:

```bash
aws bedrock put-trusted-access-program-account-enrollment \
  --program-identifier anthropic-zdr-platform \
  --opt-in enabled \
  --region us-east-1
```

An `eligible` status isn't the only condition for the second command. Run it only after all traffic that isn't eligible for ZDR has left the account, because opting in covers everything that the account sends to the models in AWS's program.